Override values in `agent_with_overrides`, which reconfigures an agent for one Claude Managed Agents session, take the place of the agent's values and are never merged with them. A `tools` array that contains a single new tool gives the session exactly that tool and none of the agent's others. To extend the set, list every tool the session should have, as in this Python SDK call:

```python
session = client.beta.sessions.create(
    agent={
        "type": "agent_with_overrides",
        "id": agent.id,
        "tools": existing_tools + [new_tool],
    },
    environment_id=environment_id,
)
```